A business development analyst at a small engineering firm spends much of her week trying to learn what the US government buys and from whom. Her team already works with Claude, and she wonders whether an add-on exists that would let her look up this kind of information from there.

The Claude marketplace lists a plugin for this purpose, called Tango. Its one-line description reads "Search for US Government Contracting Data," which matches what she is after. The subject is contracting by the United States government, and the job of the plugin is searching that data. To get it, she goes to the Tango listing at claude.com/marketplace/plugins/tango and uses the "Add to Claude" link, which opens in a new tab.